A solo developer making a travel-planning app wants Claude to find current festival dates online and run some calculations. She has begun sketching a search wrapper and a code sandbox, and she would rather not host either.

Server-executed tools on the Claude API remove that work, because Anthropic runs their code. There are four: `web_search`, `web_fetch`, `code_execution`, and `tool_search`. For her app, `web_search` covers the festival lookup and `code_execution` covers the calculations.

Her part is to enable the tools in the request, and the server handles everything else. With a tool that runs in her own application, she would send the output back in a `tool_result` block. For these four tools she never constructs a `tool_result` block, so the wrapper and the sandbox can come off her plan.